**`read_page` and `find`: the two output limits**

`read_page` and `find` are page-reading members of `browser_toolset_20260801`, the Claude API's browser use tool, and each has a ceiling. Text from `read_page` stops at 50,000 characters, and the result must state that the cap was hit. `find` hands back 20 matches at most. Your executor, the application code that runs the browser, applies both conventions, as the API doesn't enforce them. On supported models such as `claude-opus-5-5`, Claude follows a capped read with a narrower one, using a smaller `depth` or a `ref` that scopes the read to one element's subtree.